A flight-rebooking assistant written in Java streams Claude's replies, and its team wants the dashboard to separate errors the Claude API reported from network trouble. The Anthropic Java SDK provides broad classes in `com.anthropic.errors` for this split.

`SseException` is an error event that arrives inside a stream. `AnthropicServiceException` is wider: it covers every error response and every error event in a stream. `AnthropicIoException` handles a connection failure, a client timeout (the SDK stopped waiting), or a connection that drops in mid-stream. `AnthropicException` catches all of these.

Because a class also catches its subclasses, put `SseException` before `AnthropicServiceException` and keep `AnthropicException` last. To label dashboard entries, read the error's `type()` and its `errorCode()`, which names a specific cause on some errors. Each method returns an `Optional`, so check for a value before using it.